Midway through setup, brand protection manager Lucia sees a list of her tools with different symbols beside them and wants to know which ones she can rely on. The ip-legal plugin's cold-start-interview skill (Anthropic's claude-for-legal repository) has Claude report each integration in one of three forms:

```
✓ [Integration] — connected (tested)
⚪ [Integration] — configured but not verified. Open your MCP settings to confirm.
✗ [Integration] — not found. [Feature] will fall back to [manual alternative]. [How to connect.]
```

The ✓ appears only after a successful test, such as a simple MCP list or search call, and never on configuration alone. The ⚪ means Claude had no way to probe the connector, so Lucia confirms it in her MCP settings. The ✗ comes with the manual fallback and the steps to connect.